"06 — Post-parity burndown", a prompt in Anthropic's Claude Code Migration Kit for language migrations, states its premise in one sentence: "The port shipped bug-for-bug; the markers are everything it deferred." The markers in question are `BUG(port)`, `TODO(port)` and `PERF(port)`, left in the ported code. Because the prompt treats those three marker types as the full record of deferred work, the burndown consists of collecting them and deciding what to do with each one.